**A 12-skill Claude plugin for website forms**

Someone who needs both a website form and the wording that goes on it can find a plugin for that pairing in the Claude plugin marketplace. Twelve skills are bundled in it, and its listing says they serve to design website forms and to write form copy focused on conversion. Automations.app is the company behind it, and the plugin's name is Form Design & Copy.